Kwame does the books for an online tutoring marketplace. A report gives total revenue, revenue per student and the number of students, and he wonders whether the three figures agree and whether the logic holds on small slices of data.

Two techniques in the `/validate-data` skill of Anthropic's Data Analyst plugin address this. "Reverse engineering" works back from a total: if total revenue is X, does per-user revenue times user count approximately equal X? Kwame multiplies revenue per student by student count and compares the product with the reported total. The match only needs to be approximate.

"Boundary checks" shrink the analysis instead. The skill asks what happens on filtering to a single day, a single user or a single category, and whether those micro-results are sensible. Kwame filters to one Tuesday, then one student, then the math category, and judges each result.